Diego, a product marketer, asked Claude in his launch channel to check open items against the launch plan in Drive, and it worked. He is about to ask the same thing in a different Slack channel and assumes the document will be just as reachable there.

That assumption may be wrong. With Claude Tag, which is Claude working inside Slack channels, what a session can reach is set per channel. A session, the working run behind a thread, operates through the connections of the channel it lives in, and an organization admin sets those connections. In the launch channel, the plan came through that channel's Drive connection.

Diego has two options. He can type `@Claude` with his request in the channel that has the Drive connection, or he can ask an admin to set a Drive connection for the other channel.